**`ui/open-link` while an approval request is waiting**

A `ui/open-link` request from an MCP App does not always produce Claude's **Open external link** confirmation modal. On the web and in Claude Desktop, Claude can refuse the request outright while an approval request is waiting. No modal appears in that case, and the app receives a result with `isError: true`, the same result it gets when a user dismisses the modal.